**Q: I think the Zoom plugin's duplicate-tracking code drops old event IDs after a couple of hours instead of keeping them forever. Did I get that right?**

You did. The retry-deduplication code in the webhook server example of the partner-built Zoom plugin (anthropics/knowledge-work-plugins) records the ID of each processed event in a `Set` called `processedEvents`, so that a retried delivery is recognized as a duplicate. After handling the event and sending status 200, it schedules a timer that deletes that ID 2 hours later. The delay is written in milliseconds, and `eventId` is the unique ID built for the event:

```javascript
// Clean up old entries after 2 hours
setTimeout(() => processedEvents.delete(eventId), 2 * 60 * 60 * 1000);
```